Claude Models on Google Cloud offers the same extended thinking support in its Anthropic managed form as in its Google managed form. Extended thinking is a legacy Messages API feature where a request names a reasoning budget in `budget_tokens`. Under either form of management, Claude Opus 4.5 and Claude Haiku 4.5 are listed as available, while Claude Opus 4.6 and Claude Sonnet 4.6 are listed as deprecated. Support for this feature therefore gives no reason to prefer one of the two offerings.